A musical instrument rental shop's developer has a fresh token on the clipboard and was about to save it in a scratch file to load it into Kubernetes. No file is needed. When replacing the certificate authority (CA) that setup created for a Claude Enterprise MCP tunnel on Helm, the setup token (created by an Owner under **Setup tokens**) is pasted at a prompt:

```bash
kubectl -n mcp-tunnel delete secret tunnel-setup --ignore-not-found
(
  printf 'Setup token: '; read -rs TOKEN; echo
  [ -n "$TOKEN" ] && printf %s "$TOKEN" |
    kubectl -n mcp-tunnel create secret generic tunnel-setup \
      --from-file=setup-token=/dev/stdin
)
```

The first line removes any existing `tunnel-setup` Secret. The subshell then asks for the token and creates the Secret only if something was entered. On success, `kubectl` prints `secret/tunnel-setup created`. An install that isn't named `mcp-tunnel` uses its own name instead.